Getting post-closing tracker data out as a flat file or table is a matter of two choices: the format (CSV or markdown table) and the part to include (everything, consents, contracts or the workplan). With neither choice made, the result is a CSV covering all sections. An attorney who wants only the consents as a markdown table would run:

```
/corporate-legal:integration-management --export --format table --section consents
```

This is Mode 5, Export, of the integration-management skill in Anthropic's corporate-legal plugin (claude-for-legal repository).